After a reorganization at a manufacturing company, a nightly job that Oluwaseun maintains starts failing. It used to add new cost center names to a label category for Claude projects, and now every attempt returns `400` with the error code `tag_key_archived`.

The job calls the Add Project Tag Value endpoint of the Claude Admin API, in beta for eligible Claude Enterprise organizations. The error means the project tag key itself, the category that the values belong to, has been archived. An archived tag key cannot take new values, so rewording the value won't help.

Archiving also limits what projects can do with the key. A project's value for an archived tag key can only be removed or sent back unchanged. Oluwaseun should take that key's `tkey_` ID out of the nightly job, and not plan to change existing projects to a different value under it.